**I want to log every tool call my self-hosted environment executes. How do I wire up the pieces without the full worker?**

In the Anthropic TypeScript SDK, drive the poller and the session tool runner yourself. Per-session calls also authenticate with the environment key, so create a client that uses it, and skip work items that aren't managed-agents sessions:

```ts
import {
  betaAgentToolset20260401,
  type AgentToolContext,
} from '@anthropic-ai/sdk/tools/agent-toolset/node';

const environmentKey = process.env.ANTHROPIC_ENVIRONMENT_KEY!;
const sessionClient = client.withOptions({ authToken: environmentKey });

for await (const work of client.beta.environments.work.poller({
  environmentId: process.env.ANTHROPIC_ENVIRONMENT_ID!,
  environmentKey,
})) {
  if (work.data.type !== 'session') continue;
  const ctx: AgentToolContext = { workdir: '/workspace', client, sessionId: work.data.id };
  for await (const call of sessionClient.beta.sessions.events.toolRunner(work.data.id, {
    tools: betaAgentToolset20260401(ctx),
  })) {
    console.log(`${call.name} -> ${call.isError ? 'error' : 'ok'}`);
  }
}
```

Each yielded call exposes `name` and `isError`. The session tool runner sends no heartbeats for the work item, and `setupSkills(ctx)` is what downloads the session's skills. Run the toolset in a container or other isolation boundary you control, since it operates directly on the host.